Running a bike repair shop, Lena wants a script that produces a one-page notice with two lines of text and a rule beneath them, each placed at a position she chooses.

The basic reportlab example in the `pdf` skill of Anthropic's research-agent demo (anthropics/claude-agent-sdk-demos) fits. A canvas, created with `canvas.Canvas` from `reportlab.pdfgen`, is the surface to draw on. The page size `letter` comes from `reportlab.lib.pagesizes` and unpacks into `width, height`, so positions can be written relative to the page height, as in `height - 100`. `c.drawString(x, y, text)` places text, `c.line(...)` draws a line, and `c.save()` writes the file.

```python
from reportlab.lib.pagesizes import letter
from reportlab.pdfgen import canvas

c = canvas.Canvas("hello.pdf", pagesize=letter)
width, height = letter

c.drawString(100, height - 100, "Hello World!")
c.drawString(100, height - 120, "This is a PDF created with reportlab")
c.line(100, height - 140, 400, height - 140)

c.save()
```